"Show the user what changed and confirm before writing" is the last step in a set of instructions for managing client matters in Anthropic's claude-for-legal repository. Before reaching it, Claude is directed to begin by reading the practice-level CLAUDE.md, which is the practice profile, and to pick the subcommand from the first token of `$ARGUMENTS`, such as `switch` or `close`. These instructions belong to the matter-workspace skill of the ip-legal plugin.